**What's so dangerous about `dangerouslyAllowBrowser`? It looks like one line that saves me from writing a server for my Claude app.**

The danger is credential theft. In the Anthropic TypeScript SDK, browser support is off by default, and this client option turns it on:

```typescript
const client = new Anthropic({ dangerouslyAllowBrowser: true });
```

Once your API credential lives in code that runs in a webpage, anyone who can open that page can copy it and use it for anything that the credential allows. Make Claude API calls from your own back end instead, and do so even when the app is an internal tool. The option also isn't a guarantee of access: some organization and workspace settings, such as zero data retention (ZDR), still block browser requests with a 401 error.